nCino Mortgage LO MCP, the Claude marketplace plugin that connects Claude to an nCino mortgage pipeline, lists seven tools for partners. The names `ncino_mortgage_create_partner`, `ncino_mortgage_get_partner`, `ncino_mortgage_list_partners` and `ncino_mortgage_update_partner` use the same four verbs as the plugin's loan tools. The other three partner tools are `ncino_mortgage_enable_partner`, `ncino_mortgage_disable_partner` and `ncino_mortgage_send_partner_invite`.